Luis runs finance for an outdoor festival organizer and is asked to look over a staging contract. His concerns are practical: what cover the contractor must carry, what happens if a storm cancels the weekend, and when invoices fall due.

The review-contract skill, found in the Legal Productivity Plugin in Anthropic's anthropics/knowledge-work-plugins repository, has key review points for each. For insurance, they are coverage requirements, minimums and evidence of coverage. For force majeure, the clause dealing with events outside the parties' control, they are scope, notification and termination rights. For payment terms, they are net terms, late fees, taxes and price escalation. The skill has Claude assess these clauses against the organization's playbook or generic standards, and its analysis should be reviewed by qualified legal professionals before Luis relies on it.